**Applying bonus rates by job level in a headcount model**

Directors at 20%, managers at 15% and ICs (individual contributors) at 10%: these bonus percentages, combined with benefit rates drawn from an Assumptions tab, went into a fully-loaded cost per employee in Claude Academy's HR headcount planning tutorial. The user asked in one sentence for a new column based on the Assumptions tab's rates. The formulas carrying that level-based logic were written by Claude for Excel, the spreadsheet sidebar that comes with every paid plan.